The `git` block in a self-hosted Claude Managed Agents server's YAML settings file opens GitHub or another Git host to agents. Hosts go under `allowed_hostnames`, and branches that agents may push to go under `allowed_push_refs`:

```yaml
git:
  allowed_hostnames:
    - github.com
  allowed_push_refs:
    - refs/heads/agent/
```

After editing the file, apply the change. Be aware that every allowed branch is open to force pushes from agents, which can wipe out its history. Nothing but the Git host can block a force push, so set up protection there for the branches that matter.